**If I just type "set up OneSignal" in Claude Code with the OneSignal plugin installed, what does that kick off?**

That request triggers the plugin's setup skill, the first of its three skills (setup, credentials and verify). Setup looks at your project and detects the platform or framework, for example Expo, Flutter or a web app. It guides you through uploading your push credentials, and it installs and sets up the OneSignal SDK in your codebase. The skill also adds a verification helper that is debug-only. The plugin shows every file change as a diff for your approval first, so you see the SDK installation and the helper before they are applied.